**Q: My script builds each MCP server's `name` from its host and port. Good idea for Claude Opus 5.6?**

No. A host-and-port string such as `localhost:8080` contains a colon, and on Claude Opus 5.6 and Claude Sonnet 5.6 the Messages API rejects MCP server names with unsupported characters, as well as empty or overlong ones. The result is a 400 error with code `mcp_server_name_invalid`.

For the MCP connector (beta), give each server a short name built from ASCII letters, digits, hyphens and underscores. The address belongs in `url`:

```json
{
  "type": "url",
  "url": "https://example-server.modelcontextprotocol.io/sse",
  "name": "example-mcp"
}
```

Use the same value, `example-mcp`, as `mcp_server_name` in the server's `mcp_toolset` entry in `tools`.